# Lookup table: Anthropic Terraform types by cloud platform

Use this table to check a type before adding it to a configuration for the Anthropic Terraform provider. "AWS" means Claude Platform on AWS, and "Google Cloud" means Claude Models on Google Cloud (Anthropic managed). Each `beta_` type calls a beta API.

| Purpose | Types | AWS | Google Cloud |
| --- | --- | --- | --- |
| Agents and environments | `anthropic_beta_agent`, `anthropic_beta_environment` | Listed | Listed |
| Vaults and their credentials | `anthropic_beta_vault`, `anthropic_beta_vault_credential` | Listed | Listed |
| Skills | `anthropic_skill` | Listed | Listed |
| Memory stores and memories | `anthropic_beta_memory_store`, `anthropic_beta_memory` | Listed | Listed |
| Workspaces, external keys, telemetry | `anthropic_workspace`, `anthropic_external_key`, `anthropic_telemetry_destination` | Listed | Listed |
| Deployments | `anthropic_beta_deployment` | Not listed | Listed |
| Rate limit data sources | `anthropic_rate_limits`, `anthropic_workspace_rate_limits` | Not listed | Listed |

For the resources in the first six rows, any data sources they have are usable on the platforms that list them.

Five more entries appear on both platforms: `anthropic_beta_skill`, `anthropic_beta_telemetry_destination`, `anthropic_beta_workspace`, `anthropic_compliance_settings` and the `anthropic_models` data source. The two lists therefore match everywhere except the last two rows of the table, which hold three types that only Google Cloud lists.

Claude Managed Agents on Amazon Bedrock is a separate platform from Claude Platform on AWS, and the table doesn't describe it. Its types carry `bedrock` in their names: `anthropic_beta_bedrock_agent`, `anthropic_beta_bedrock_memory_store` and `anthropic_beta_bedrock_memory`, together with their data sources. On that platform, the provider block's `workspace_id` names an Amazon Bedrock project.